**One short line per agent for a script to read**

A script that loops over agents may need only each one's identifier, name and model. In Anthropic's `ant` CLI, `--transform` with a GJSON path trims every item and `--format jsonl` emits the results as JSON Lines:

```sh
ant beta:agents list --transform '{id,name,model}' --format jsonl
```

Keep the format flag when trying this by hand: without `--format`, a list at a terminal opens `explore`, an interactive view that ignores the transform. Agents sit under `beta:` because they are a beta part of the Claude API.